A veterinary clinic network keeps its booking tools in five codebases: a Python reporting job, a TypeScript web dashboard, a Go reminder service, a C# front-desk app and a Ruby billing site. The lead developer wants each of them to be able to pass multi-step chores to an assistant that runs code on its own, and she needs to know which package goes where.

Claude Managed Agents, currently in beta, fits this need, and each codebase reaches it through the Anthropic SDK for its language:

| Codebase | Language | Command |
| --- | --- | --- |
| Reporting job | Python | `pip install anthropic` |
| Dashboard | TypeScript | `npm install @anthropic-ai/sdk` |
| Reminder service | Go | `go get github.com/anthropics/anthropic-sdk-go/v2` |
| Front-desk app | C# | `dotnet add package Anthropic` |
| Billing site | Ruby | `bundle add anthropic` |

Two details are easy to mistype: the Go module path ends in `/v2`, and the C# package is spelled `Anthropic` with a capital A.